**Which library converts Managed Agents output into something the CopilotKit finance demo can display?**

That job belongs to `@ag-ui/claude-managed-agents`, an upstream package published on npm. The CopilotKit finance assistant quickstart, found at `managed-agents/copilot-kit-ag-ui` in Anthropic's `anthropics/claude-quickstarts` repository, is a chat app where a Claude Managed Agent acts as a personal finance assistant. Anthropic hosts the agent loop and its container, and CopilotKit renders the chat. The translation between Claude Managed Agents and AG-UI comes from `@ag-ui/claude-managed-agents`, so the quickstart depends on that package and does not implement the translation itself.